Whole reply or event stream: the Anthropic PHP SDK offers both for Claude API messages. Code that needs the finished result reads content blocks from `$message->content` after calling `$client->messages->create(...)`. Code that prefers Server-Sent Events (SSE) loops over a stream object instead, which requires an HTTP client that does not buffer the body if events are to come one by one:

```php
foreach ($stream as $event) {
    echo $event->type . PHP_EOL;
}
```

The `$stream` variable in this loop is the return value of `$client->messages->createStream(...)`.